**Q: A coworker pointed me at the guided demo in Anthropic's agent-sdk-workshop repo. Before I clone it, what does it actually show?**

It shows one Claude Agent SDK agent improving at a fixed job as capabilities are added. The demo lives in `01-guided-demo`, and you run the same Python agent four times, flipping one switch between runs. The job is to brief you on a fictional company before a meeting.

At Stage 0 the agent, which is configured with `claude-sonnet-4-6`, has nothing to search and guesses. By Stage 3 it searches data sources, hands fact-checking to a sub-agent (a second agent that the main one delegates work to), and remembers your preferences from last time. Because the task stays constant, you can compare each run with the one before it.